**My label image is a file on my laptop. In Python, how do I get it into a form I can put in a Claude API request?**

Turn it into a base64 string, a text encoding of the file's bytes. The Claude Cookbook's "Using vision with tools" recipe does this with a small helper:

```python
import base64

def get_base64_encoded_image(image_path):
    with open(image_path, "rb") as image_file:
        binary_data = image_file.read()
        base_64_encoded_data = base64.b64encode(binary_data)
        base64_string = base_64_encoded_data.decode("utf-8")
        return base64_string
```

Three steps matter here. The file is opened with `"rb"` so you read raw bytes, `base64.b64encode(binary_data)` encodes them, and `.decode("utf-8")` converts the encoded result into a string. That returned string is what goes in the `data` field of the image content block you send to Claude.